**Q: I'd like my allow/deny rules for claude.ai uploads to depend on who is uploading. Will I know the person, or just the file?**

You can know both. With file checks (in beta for Claude Enterprise, part of Inference hooks), the request that reaches your AI security server is called a file frame. It carries:

- the file's metadata and sensitivity labels
- the file's content, only if **Send file content** is on
- the member's ID, email address and group names, each when available
- the app that the member used
- the conversation ID, if the app sends one

Because the ID, email address, group names and conversation ID can each be missing, write rules that still reach a decision when one of them is absent.